**Locking down telemetry export completely**

*Our platform team wants developer roles unable to change anything about telemetry destinations on Claude Platform on AWS. What has to go in the deny statement so there are no gaps?*

Name all six AWS IAM actions that cover write routes under `/v1/organizations/telemetry_destinations`:

```text
aws-external-anthropic:CreateAccountTelemetryDestination
aws-external-anthropic:UpdateAccountTelemetryDestination
aws-external-anthropic:DeleteAccountTelemetryDestination
aws-external-anthropic:TestAccountTelemetryDestination
aws-external-anthropic:AddTelemetryDestinationWorkspace
aws-external-anthropic:RemoveTelemetryDestinationWorkspace
```

Wildcards on the usual verbs leave a gap: denying only `aws-external-anthropic:Create*`, `Update*` or `Delete*` still allows adding and removing workspaces. The first four actions are account-scoped, so a workspace ARN has no effect on them; use `Resource: "*"`. The last two apply to the workspace in the route, and only on a destination whose **Workspaces** option is **Selected**.